**Organization settings > API in claude.ai**

The page labeled **API** under **Organization settings** in claude.ai contains a **Keys** section, where a Claude Enterprise organization's Admin API keys can be deleted. Its address is https://claude.ai/admin-settings/api-access. A second location offers the same deletion: the API keys page of admin.claude.com, at https://admin.claude.com/api-keys. A typical reason to visit either is clearing out keys whose creator has left, once replacements are in use.